**The `slack` body parameter of Set Up Slack Channel**

`slack` is the object in the body of Claude Tag's beta Set Up Slack Channel request (`POST /v1/organizations/claude_tag/slack_channels`) that says which channel to set up, using Slack's own identifiers. Its `channel_id` starts with `C` or `G`, and its `workspace_id` starts with `T`. Each string is 2 to 32 characters long. The workspace has to be one that the organization owns.

```json
{
  "slack": {
    "channel_id": "C0456EFGH",
    "workspace_id": "T0123ABCD"
  }
}
```